**Was it canceled or did it expire? Reporting the difference in Rust**

Some requests in a Claude Message Batch end without succeeding and without erroring: they were canceled, or they expired. The Anthropic Rust SDK does not place them in `MessageBatchResult::Succeeded` or `MessageBatchResult::Errored`, so arms for those two variants never see them. A last catch-all arm picks them up, and with `id` holding the request's `custom_id`, it prints which kind of result occurred through `other.kind()`.

```rust
other => eprintln!("[{id}] {}", other.kind()), // canceled or expired
```